A dashboard that shows the primary agent and its subagents typing at the same time in Claude Managed Agents has to open several streams: `GET /v1/sessions/{id}/events/stream` for the primary thread and `GET /v1/sessions/{sid}/threads/{tid}/stream` (beta-gated) for each child. Live previews, the partial text sent while the model generates, are limited on every connection to the thread being read there. The state that gathers this partial text should be divided along the same lines and not shared between streams, which means a separate accumulator instance per connection.